A project manager at a construction company has heard that ready-made toolkits exist for Claude Cowork, but he doesn't know where to look or whether one suits his status updates.

These toolkits are plugins, installable packages that bundle skills, subagents, and connectors around a specific job. He can come across them in two ways. The direct route is to browse the Claude Cowork plugin marketplace, which shows the plugins that are available. The other route is to carry on working and wait, because Claude may suggest a plugin when it notices that a request would benefit from one.

If he wants to see the options today, the marketplace is the place to open. If he has no particular plugin in mind, he can make his requests as usual and consider a suggestion should Claude offer one.